One Haiku model, `claude-haiku-5-5`, can direct a browser that your application runs, and so can three Sonnet models: `claude-sonnet-5`, `claude-sonnet-5-5`, and `claude-sonnet-5-6`. Four Opus models qualify, namely `claude-opus-4-8`, `claude-opus-5`, `claude-opus-5-5`, and `claude-opus-5-6`. The remaining six are `claude-fable-5`, `claude-fable-5-1`, `claude-fable-5-2`, `claude-mythos-5`, `claude-mythos-5-1`, and `claude-mythos-5-2`. Together they form the supported model list for the Claude Platform browser use tool, whose type is `browser_toolset_20260801`.